A customer support lead at a bike retailer has two old replies to complaints and no written rules on how such replies should sound. She asks how much weight generated guidance for that situation deserves.

The Brand Voice plugin, which Tribe AI built for Claude Cowork, handles tone per context in a guideline section called the Tone Matrix. Its confidence scoring guide rates the Tone Matrix High when explicit tone guidance exists for the context and matches observed behavior. It is Medium when tone is inferred from 3+ examples of content in that context. It is Low when tone is inferred from 1-2 examples, or extrapolated from similar contexts.

Two replies put her case at Low. A third example would meet the Medium bar, while High would take explicit guidance that matches what her team actually writes.